The `unexpected tool_use_id` error can follow threshold compaction (beta, `compact_20260112` edit) in the Claude API when an async tool call was still running at the `compaction` block and the earlier messages were removed. Lacking those messages, the API has no way to pair the call's later `tool_result` blocks with the call. To prevent it, pass the block back as usual and keep every original message before it. Keep them even once the call has ended.